# How to run the pre-flight check in canva-creator

The canva-creator skill in Anthropic's small-business plugin turns an approved content brief into a campaign. Before Stage 1, the posting calendar, it has Claude confirm five items.

1. **Confirm the brief.** The owner must have referenced or pasted an approved brief. If neither has happened, Claude says: "I'll need the content brief before I can build the campaign. Do you have one from the content-strategy skill, or would you like to write one now?"

2. **Confirm the Canva tier.** According to the skill, Pro and Teams have no autofill API, so a template must be selected manually from the user's library. Enterprise can autofill from brand templates.

3. **Confirm the HubSpot tier.** The skill states that social staging requires Marketing Hub Professional. On Starter or Free, Claude skips Stage 5, which is HubSpot staging, and exports a CSV instead. The details are in `reference/hubspot-staging.md`.

4. **Confirm brand assets.** With a Shopify or Square storefront connected, Claude reads the product list first and collects titles, image URLs and prices for every product that the brief names. That list becomes the starting photo inventory, and Claude asks only about products for which the store has no image. The pull is read-only. Nothing goes to Canva until Stage 2 step 5, and at that point only the images needed by the approved calendar's slots are uploaded. With no storefront, Claude confirms the path to product photos on disk or confirms that the brand kit is live in Canva.

5. **Show the generation budget.** Claude estimates the campaign's Canva volume and presents it to the owner before Stage 1 begins.